**Q: I'm new to message threads on the Claude API. If only new messages get sent, can I still see the whole history from the SDK helper? And which response it picks up from?**

Yes, the helper exposes both. In this beta (`message-threads-2026-08-12`), each later turn continues from the `id` of the previous response.

The full conversation is `thread.messages`. C# spells it `thread.Messages`, Go `thread.Messages()`, Java `thread.messages()` and PHP `$thread->messages()`.

The response `id` that the next turn continues from is `thread.previous_message_id`. TypeScript uses `thread.previousMessageId`, C# `thread.PreviousMessageID`, Go `thread.PreviousMessageID()`, Java `thread.previousMessageId()` and PHP `$thread->previousMessageId()`. C# and Go capitalize `ID` in full.

In Python, with an existing helper named `thread`:

```python
print(thread.messages)
print(thread.previous_message_id)
```